**Decision guide: can my current Claude account accept this artifact invite?**

This guide follows the Claude changelog entry of December 10, 2026 on invites in Artifacts, a feature of Claude. The changelog labels the entry with three fields: Product is Claude, Feature is Artifacts, and Account type is Individual. In the questions below, the owner is the person to whom the artifact belongs, and the invitee is the person who received the invite.

**Was the invite sent to an email address that you don't use with Claude?** If so, you are in the case that the entry addresses. It announces that such an invite can now be accepted with the Claude account you already have.

**Which plan is the artifact's owner on?** Accepting with an existing account works for invites to artifacts whose owner is on a Pro, Max, or Ultra plan. The condition refers to the plan of the person who owns the artifact, and those three plans are the ones named.

**Is a company domain restriction involved?** The entry states, "Company domain restrictions still apply." The December 10, 2026 change does not lift them.

**Are you signed in to the account you want to use?** The way to accept is to open the invite while signed in to your existing Claude account. When the owner is on one of the three named plans and no company domain restriction stands in the way, that account can accept the invite even though it went to another address.